**`sessions.resources.add` and `list` (Anthropic Python SDK, beta)**

`client.beta.sessions.resources.add(session_id, **params)` attaches a resource to a Managed Agents session in the Anthropic Python SDK. It sends POST `/v1/sessions/{session_id}/resources` and returns a `BetaManagedAgentsFileResource`. The method name is `add`; this beta resource does not use `create`. Its companion `client.beta.sessions.resources.list(session_id, **params)` returns the session's resources as `SyncPageCursor[BetaManagedAgentsSessionResource]`, an item type different from the one that `add` returns.

```python
# client: Anthropic Python SDK client; *_params: request parameters
resource = client.beta.sessions.resources.add(session_id, **add_params)
resources = client.beta.sessions.resources.list(session_id, **list_params)
```